**`claude mcp get <name>` after an unconfirmed change**

`claude mcp get <name>` is the Claude Code command to run after a "may not have been saved" or "may not have been removed" error, because it shows whether the change to a Model Context Protocol (MCP) server is on disk:

```text
claude mcp get example
```

If the server is missing after an add, run the same add command again. If it's still listed after a remove, repeat the remove command. Local scope is per project, so check a `local`-scope server from the project directory it belongs to.